**Our files are in SharePoint and our deals are in HubSpot. Can Cowork get to either?**

Yes, both. Claude Cowork has cloud storage connectors for documents that don't live on your local machine: SharePoint or OneDrive via Microsoft 365, Google Drive, and Box. It also connects to CRM and project tools, including Notion, HubSpot, Salesforce, Asana, Linear, and others; choose based on what your team uses and where your real data lives. If you're unsure where to begin, start with the app that holds most of your work context. For many users, email and cloud storage (for example Google Drive, Box, or M365) turn out to be the highest-value first connectors.